**Q: I came across something called Kuliko AI while browsing Claude's marketplace. What does it actually do?**

Kuliko AI is a partner plugin in the Claude marketplace, listed with the tagline "Your Learning Companion." It links your Kuliko study library to Claude so that material you already have can be converted into study aids. The inputs named in its listing are notes, PDFs, slides and documents. The outputs are flashcards, quizzes, summaries and mind maps. For example, a set of lecture slides in your Kuliko library could become a quiz or a deck of flashcards. Kuliko describes the conversion as instant and says that the resources are generated from your own notes.